**Q: I've always heard that every design system for Claude Desktop on 3P must ship a hand-written `tokens.css`. Still true?**

It depends on how you add the design system. In Claude Desktop on third-party (3P) 6.6395.0 or later, a folder that you add in Settings can skip `tokens.css`, the stylesheet version of your brand values. Claude Desktop generates the file from `tokens.json`.

Check the top of any existing `tokens.css` as well: if its first comment says it was generated from `tokens.json`, Claude Desktop replaces the file.

Plugins are the exception. A design system packaged as a plugin, which is how an admin shares one with the organization, must always include `tokens.css`.